**Text at the top of a response does not rule out a tool call**

Code that inspects only the first content block of a Claude API response can miss a tool request. A response might open with a `text` block such as "I'll check the current weather in San Francisco for you." and place the call after it. Because the shape of a response depends on whether a client tool or a server tool is involved, look at the whole thing. A client tool call, which your code must execute, shows up as one or more `tool_use` blocks alongside a `stop_reason` of `tool_use`.